**Footnotes for a "Claude activity by API key" slide**

The slide's table was built from `/v1/organizations/usage_report/messages`, the usage endpoint of the legacy Usage and Cost API for Claude Console organizations, grouped by API key. Attach these notes whenever it is circulated.

¹ **The row with no key.** Its `api_key_id` is `null`. It holds usage from playground in the Claude Console, and from the legacy Anthropic Workbench for earlier periods. Such usage is never tied to an API key.

² **An unfamiliar `svac_...` account in the underlying report.** Anthropic manages that service account, and some Claude Managed Agents sessions report their usage under it. Looking for it among the service accounts we created will find nothing.

³ **Code execution is missing from the table.** The usage endpoint doesn't include it. Its cost is found in `/v1/organizations/cost_report`, under `Code Execution Usage` in the description field. Requesting `group_by[]=description` there also yields parsed fields such as `model` and `inference_geo`.

⁴ **Priority Tier traffic.** To isolate it, filter or group the usage endpoint by `service_tier` and look for `priority`. The cost endpoint has no figures for it.

⁵ **Claude Code dollars per key.** The table shows tokens. For Claude Code cost by API key, call the cost endpoint of the Usage and Cost Analytics API (beta) with `products[]=claude_code` and group by `api_key_id`, where a per-user query would group by `actor`.